# Checklist: Managing Claude Managed Agents with the Anthropic Terraform Provider

Besides organization resources such as workspaces and service accounts, the Anthropic Terraform provider manages Claude Managed Agents resources, such as agents, environments, and vaults. This checklist covers what to confirm before applying a configuration for them.

- [ ] **The credential fits.** Claude Managed Agents resources need an API key or a profile for the workspace. An Enterprise Admin API key is a different requirement. It applies to RBAC, plugin marketplaces, and Claude Tag, and it must carry that feature's scopes.

- [ ] **The organization is named.** The `organization_id` argument identifies the organization to manage, and `ant auth status` shows the ID.

- [ ] **The workspace choice is deliberate.** Setting the optional `workspace_id` also pins the workspace that the resources live in.

```terraform
provider "anthropic" {
  organization_id = "00000000-0000-0000-0000-000000000000"

  # Optional: also pins the workspace the resources live in.
  # workspace_id = "wrkspc_00000000000000000000000"
}
```

- [ ] **State and plan output are protected.** System prompts, tool schemas, memory content, and inline skill files all appear there in plain text, along with the rest of the configuration. Treat both as sensitive data.

- [ ] **No MCP server URL carries a token.** Terraform state holds the MCP server URLs of every agent that Terraform reads. Agents listed by `anthropic_beta_agents` count as well. Move any token out of the URL and into a vault credential.